A ferry company generates timetable announcements with Claude, calling Amazon Bedrock's InvokeModel API. To try two experimental features, its developer wrote request-signing glue that squeezes in an extra `anthropic-beta` header, copied from a Claude API example. Nothing about the responses changed.

InvokeModel doesn't look for beta names in a header. It reads them from the request body, in an array called `anthropic_beta`, spelled with an underscore. Each name is its own element:

```json
"anthropic_beta": ["feature1", "feature2"]
```

The developer can delete the header glue and add that field to the body, replacing the placeholders with exact documented names. One comma-joined string is the header style, whereas this array takes one name per element. The rule is specific to InvokeModel: Claude in Amazon Bedrock on `bedrock-mantle` endpoints does use the `anthropic-beta` header. Not every platform accepts every beta.